**Questions developers ask about trusting eval hill-climb results**

Hill-climbing is the practice of improving a Claude-powered app in rounds against a fixed eval, as the `/claude-api hillclimb` workflow does. These questions concern the grader, the data split and the evidence.

*We validated the eval before round one. Can the grader still be wrong?*
Yes. The initial check establishes trust at the start only. A rubric may be slightly off for a single feature, or a canonical answer may have become outdated. This is called mid-run grader drift. Watching for suspicious score spikes will not catch it, because it appears as a feature whose score refuses to move regardless of the content added.

*If we correct the rubric now, can we keep the scores from earlier rounds?*
Not as they stand. Re-grade everything under the corrected rubric, measure how far the scores shifted, and then decide with whoever owns the app whether the rounds already run remain valid. Re-grading is done from each variant's stored outputs, comparing old grades with new ones before overwriting.

*We never divided cases into train and test. What do we report?*
Report the delta over the whole set and label it **directional**.

*We chose the optional three-way split. When is the held-back slice used?*
At the end of the loop, and on two versions only: the baseline and the winner.

*Where does someone check an individual case?*
In `report.html`, which is regenerated a final time when the loop ends, using either the full builder or the lite builder. It is the artifact for per-case detail. The full viewer gives access to transcripts, and the lite version points to trace files.